"Query this Hugging Face dataset with SQL" is an ordinary sentence, and a prompt like it is one way to invoke a skill in a Claude marketplace plugin. Three other sample prompts appear in the same listing: "Run evaluations on my model and update the model card", "Create a new dataset for instruction tuning", and "Train a model on my dataset using SFT". All four illustrate natural language invocation in Hugging Face Skills.